The browser use tool of the Claude API, which lets Claude drive a browser run by the developer's application, works with these models: Claude Opus 4.8 and later, Sonnet 5 and later, Haiku 5.5, and the Fable and Mythos models. One product is excluded regardless of the model chosen: the tool isn't available in Managed Agents.